The compartment ID is a workspace value that the sample AWS KMS key policy for customer-managed encryption keys (CMEK) on Claude Platform on AWS requires. To find it in the Claude Console, open the Data retention page, choose the workspace from the dropdown menu at the top, and copy **Compartment ID** under **Encryption key**. The Get Workspace endpoint also provides it, in the `compartment_id` field.